A weather assistant is meant to call its forecast tool, so its developer sends `tool_choice` type `tool`, then tries `any`. Each attempt earns a Claude API 400 on Claude Sonnet 5.5 and 5.6, Claude Opus 5.5 and 5.6, Claude Mythos 5.1 and 5.2, and Claude Fable 5.1 and 5.2. One supported route is structured outputs. The other mentions the forecast tool by name in the prompt, adds `strict: true` when schema-valid arguments are needed, and sets `tool_choice: {type: "auto"}`.